**Briefing: known trouble areas in the Zoom Video SDK UI Toolkit**

*Scope.* This briefing summarizes the problem areas that the partner-built Zoom plugin's ui-toolkit skill (in Anthropic's knowledge-work-plugins repository) names for Zoom's prebuilt web video UI library.

*Common problems.* Five issues are listed as common, and the skill points to its file troubleshooting/common-issues.md for them:

- the React 18 peer dependency error
- an invalid JWT token (the JSON Web Token used for authentication)
- CSS not loading
- components not showing
- session join failures

When a session does not join, the skill advises checking JWT authentication, which it calls the most common issue. For the `peer react@"^18.0.0"` error, its advice is to use the React version required by the installed UI Toolkit package, checking the peer dependencies; React 18 is common.

*Framework-specific trouble spots.* React integrations run into SSR (server-side rendering), hydration and cleanup. In Vue the concerns are reactivity and lifecycle. Angular brings module imports and AOT (ahead-of-time compilation). With Next.js the skill names the App Router and basePath; if an API returns HTML instead of JSON, it says to check basePath in the fetch URL.

*Connection quality.* The toolkit monitors connection quality through three statistics subscriptions, one per kind of media. `subscribeAudioStatisticData()` supplies audio quality stats, `subscribeVideoStatisticData()` supplies video quality stats, and `subscribeShareStatisticData()` supplies share quality stats.